Teams on three platforms can put an agent on a recurring cron schedule: Claude Models on Google Cloud (Anthropic managed), Claude Platform on AWS and the Claude API itself. The feature that does this is the scheduled deployment, reached through the Managed Agents API. Choosing a different model does not change its status, which is beta on every model. Beta headers give access to experimental features before they become part of the standard API, and the one that scheduled deployments need is `managed-agents-2026-04-01`.